**Somebody posted a chart months ago showing which Claude models do structured outputs. Can I plan our rollout around it?**

Ask the Models API instead. Any saved chart is a cached copy, and the Models API returns live capability data. List the models and read each one's `capabilities`, the nested record of supported features. With a Python SDK `client`:

```python
[m.id for m in client.models.list()
 if m.capabilities and m.capabilities.structured_outputs.supported]
```

The `m.capabilities and` guard is there because `capabilities` can be `None`. Swap the final test to answer the same question for another feature: `m.capabilities.effort.max.supported` finds models that take `effort: max`, and `m.capabilities.thinking.types.adaptive.supported` finds those with adaptive thinking.